**`display_name` and `metadata` when creating a vault (Claude Managed Agents, Ruby)**

`display_name` and `metadata` are the two keyword arguments passed to `client.beta.vaults.create` in this example from the Ruby SDK's beta Managed Agents API. A vault is a container for MCP server credentials. `display_name` labels it, and `metadata` can record which user of your own system it belongs to, here under the key `external_user_id`. The call returns an object whose `id` starts with `vlt_`.

```ruby
vault = client.beta.vaults.create(
  display_name: "Alice",
  metadata: {external_user_id: "usr_abc123"}
)
puts vault.id # "vlt_01ABC..."
```